Claude Opus 5.5 code moving to Claude Opus 5.6 on the Messages API has several specific items to work through. On Amazon Bedrock, replace the `computer_20251124` tool with the computer use toolset. Check requests that ask for fast mode, and limit each batch request to 128,000 output tokens. Other items that some starting models need are absent from the Claude Opus 5.5 steps: removing a thinking type, replacing forced tool use, and setting the effort level explicitly.